**Q: Since Claude has financial data integrations, I figured I could ask it to "Get all available historical data for the entire S&P 500" in one shot. Is that not how it works?**

A request that size is likely to fail or produce unusable results because of the sheer volume of data involved. Narrow it to a specific peer group with defined metrics and a reasonable time frame. For example:

"Retrieve the last 8 quarters of revenue and EBITDA margin for these 5 software companies: CRM, NOW, WDAY, TEAM, and ZM"

This version cuts the scope on three fronts. It covers five companies instead of a whole index, two named metrics instead of all data, and 8 quarters instead of the full history, which gives Claude a manageable request.